**We can't move off `/v1/chat/completions` yet. How should I classify billing refusals for linked customers there?**

Branch on the HTTP status together with `error.code`. In Claude Platform OAuth linked billing (beta), that endpoint sets `error.type` to `invalid_request_error` and places the error type, for example `billing_error`, in `error.code`. The specific codes that `/v1/messages` sends, like `user_profile_billing_not_authorized`, aren't included.

As a result, the two `402` errors look alike on this endpoint, and the `403` errors do as well. Work through the causes of every error that fits the status you received.

Plan for one special case: a `401` for an access token arrives in the `/v1/messages` form with the `request-id` header, even on `/v1/chat/completions`.